**Briefing for a Legal Team Lead: Adapting Anthropic's Legal Plugin**

**What is on offer.** Anthropic's repository anthropics/knowledge-work-plugins includes a legal plugin for contract review, NDA triage, navigating compliance, risk assessment, meeting prep and drafting templated responses. It has connectors, meaning links from Claude to outside tools, for Slack, Box, Egnyte, Jira and Microsoft 365. Like every plugin in the repository, it packages the skills, connectors, slash commands and sub-agents for one job function.

**Why a team would use a plugin.** The repository's README says plugins are a way to tell Claude how you like work done, which tools and data it should pull from, how critical workflows should be handled and which slash commands to expose. The intended result is better and more consistent outcomes across the team.

**What Anthropic says about customizing.** As shipped, a plugin is a strong starting point. Anthropic places its real power in tailoring it to the company's own tools, terminology and processes.

**What there is to edit.** All plugins share four parts: `.claude-plugin/plugin.json` is the manifest, `.mcp.json` holds tool connections, `commands/` contains slash commands that users invoke explicitly, and `skills/` contains domain knowledge that Claude draws on automatically. Everything is markdown and JSON files, with no code, infrastructure or build steps.

**Help with the work.** A separate plugin, cowork-plugin-management, customizes existing plugins or creates new ones for an organization's specific tools and workflows. No connectors are listed for it.